A backend engineer is starting a service in which one agent delegates to several others. Before writing code, she needs to know whether delegation is generally available and whether her calls need a flag.

In Claude Managed Agents, the `multiagent` config, which gives a coordinator agent its team of specialists, is part of the Managed Agents beta. So are its event types, such as `thread_created` and `thread_message_received`. The Claude Cookbook multiagent recipe of May 3, 2026 defines the beta identifier once in Python and passes it as `betas` when creating agents:

```python
import anthropic

client = anthropic.Anthropic()
BETAS = ["managed-agents-2026-04-01"]

agent = client.beta.agents.create(
    name="researcher",
    description="Researches an industry segment.",
    model="claude-opus-5",
    system="Research the given industry segment.",
    tools=[{"type": "agent_toolset_20260401"}],
    betas=BETAS,
)
```

She can reuse the `BETAS` constant for every agent she creates.